**Which cell each video gets in the Zoom plugin's Windows example**

The top-left cell of the grid goes to the local user's own video in the Zoom Video SDK rendering example from anthropics/knowledge-work-plugins. Remote participants fill the cells after it, taken from the `m_userWindows` map. Dividing the index by the column count gives the row, and the remainder gives the column.

```cpp
for (auto& pair : m_userWindows) {
    HWND hwnd = pair.second;
    int row = index / cols;
    int col = index % cols;
    SetWindowPos(hwnd, NULL,
                 col * cellWidth, row * cellHeight,
                 cellWidth, cellHeight,
                 SWP_NOZORDER);
    index++;
}
```

Inside `VideoCanvasManager::UpdateLayout()`, the move and resize are done by `SetWindowPos` with `SWP_NOZORDER`.